**`permission_policy` on Amazon Bedrock and self-hosted Managed Agents servers**

`permission_policy` has an extra role on Amazon Bedrock and on a self-hosted Claude Managed Agents server. There, at least one of an agent's custom tools (tools that your application runs) must set it. Otherwise the agent's `agent.custom_tool_use` events have no `evaluated_permission`, the field that a client checks before running a call.

```json
{
  "type": "custom",
  "name": "get_weather",
  "description": "Fetch current weather for a city.",
  "input_schema": {
    "type": "object",
    "properties": { "city": { "type": "string" } },
    "required": ["city"]
  },
  "permission_policy": { "type": "auto" }
}
```